# Worked Example: Drafting an Expense Summary Skill

A finance team wants Claude to format monthly expense summaries the same way each time. They build a custom skill, a folder of instructions that Claude loads when a request matches, and they plan to use it in Claude Code.

**Naming.** Their folder starts out as `Expense Summary`. A skill's `name` accepts only lowercase letters, numbers, and hyphens, with a ceiling of 64 characters, and it has to equal the directory name. They rename the folder `expense-summary/` and reuse that string.

**The file.** `SKILL.md` must begin with YAML frontmatter holding both required fields, `name` and `description`. The markdown instructions come after it.

```markdown
---
name: expense-summary
description: Format monthly expense summaries for the finance team. Use when asked to summarize or report expenses.
---

1. Group expenses by department.
2. List every item above \$5,000 separately.
3. Fill in `assets/report-template.md`.
```

**Step 2.** The first draft read `$5,000`. Claude Code, like Claude Desktop on third-party (3P), can take that `$5` for an argument placeholder and replace it with a word typed after the skill is selected with `/`. The team adds a backslash, which both products remove. Writing `USD 5,000` would also have worked, though Claude's output might then use USD too. They leave the `description` without any backslash, since the escape must stay out of that field.

**Step 3.** The template is a separate file, and it is named at the exact step where it is used so that Claude knows when to open it. It contains only the report layout. If the team later writes up its category definitions, those get a file of their own, because each supporting file should cover one thing.